Halfway through each conversation, a real-estate agent app swaps its tool set from "valuation" to "contracts". Trouble appears when Claude (`claude-opus-5`) has just called `appraise_property`, a job of several minutes, and the next request drops that tool while telling Claude the job is underway.

Telling Claude that a job is underway is what async tools on the Claude Messages API do, on Claude Opus 4.8 and newer models. A call becomes async when its first answer is a `tool_result` with `status: "running"`. That works only if the tool is a custom tool that the request defines, and a call whose tool the request no longer defines can't be async. The app should keep `appraise_property` in `tools`, beside the wait tool. The definition itself needs no change:

```json
{ "type": "tool_result", "tool_use_id": "toolu_01", "content": "Appraisal started.", "status": "running" }
```